Backward compatibility in Model Context Protocol (MCP) revision 2026-07-28 addresses earlier revisions, which established a connection-scoped session through an `initialize` handshake and allowed servers to initiate JSON-RPC requests. Clients and servers that interoperate with those revisions detect which era the counterpart belongs to and fall back. The detection mechanics are specific to each transport binding, such as stdio or Streamable HTTP.